Claude Managed Agents sessions get no Batch API discount. A session is stateful and interactive, and Managed Agents has no batch mode in which the discount could be earned. The discount remains a Messages API modifier, suited to tasks that are not time-sensitive. Other pricing rules do carry over to sessions: prompt caching multipliers apply identically, so cached context still lowers a session's token cost at the model's own cache read price.